**Q: There's a warning at the bottom of the MCP Inspector's Add server dialog about secrets. What's it telling me?**

That footer normally names the secret store in use, so you see it at the place where you type a secret. The MCP Inspector web client shows it at the bottom of **Server Settings**, **Client Settings** and the **Add / Edit / Clone server** dialogs.

It becomes a warning in four situations:

- Secrets are memory-only, which means they are lost on restart.
- They are in an unencrypted file.
- They are in a file with loose permissions.
- They are in a file that can't be read.